**Which null checks should I rewrite when upgrading the Anthropic Java SDK to v3?**

*We test lots of getter results with `!= null`.*

Start with `apiKey()` and `authToken()` on `AnthropicBackend`. In v2 each returned a `String` that was `null` when no such credential existed. In v3 they return `Optional<String>`, matching what `apiKey()` on `AwsBackend` and `BedrockMantleBackend` already did.

```java
Optional<String> apiKey = backend.apiKey();
if (apiKey.isPresent()) {}
```

The following getters keep their names and also moved from a nullable value to an `Optional`:

- `apiKey()` and `awsCredentialsProvider()` on `BedrockBackend`
- `filename()` and `mimeType()` on `McpResourceFile`
- `detail()` on `CredentialSource`
- `body()` on `HttpRequest`

Replace each `!= null` test on these with `isPresent()`.